**I just joined a support team that uses Anthropic's customer-support plugin. How does its customer-escalation skill decide that an issue should leave support?**

The customer-escalation skill, which lives in the anthropics/knowledge-work-plugins repository, groups the reasons to escalate into six categories: Technical, Complexity, Impact, Business, Time and Pattern. The first two concern the nature of the problem itself. A Technical trigger is a confirmed bug that needs a code fix, a need for infrastructure investigation, or data corruption or loss. A Complexity trigger applies when the issue is beyond support's ability to diagnose, when it requires access that support doesn't have, or when it involves a custom implementation.